**Razorpay plugin: QR code tools**

The Razorpay plugin for Claude has five QR code tools, and its marketplace listing names tracking QR code transactions among the plugin's uses. Two of the five tool names end in `by_customer_id` or `by_payment_id`. The complete group, in listing order, is as follows.

```
fetch_qr_code
fetch_all_qr_codes
fetch_qr_codes_by_customer_id
fetch_qr_codes_by_payment_id
fetch_payments_for_qr_code
```